**Data and privacy page in claude.ai: the Enterprise compartment ID**

The **Data and privacy** page in claude.ai (https://claude.ai/admin-settings/data-privacy-controls), found under **Organization settings**, is where a Claude Enterprise organization gets its compartment ID. Copy the ID from your key in the **Encryption keys** section. Claude Enterprise has just one compartment ID per organization, and it is the value used in the compartment condition of an AWS KMS key policy for Anthropic's customer-managed encryption keys (CMEK).